`/v1/organizations/service_accounts` is the collection path for service accounts in the Claude API, and it serves two operations depending on the HTTP method. A `POST` request is Create Service Account, and a `GET` request is List Service Accounts.

```
POST /v1/organizations/service_accounts
GET /v1/organizations/service_accounts
```

Both operations require an OAuth access token with the `org:admin` scope. Neither accepts an Admin API key.